**`pluginSuggestionMarketplaces`**

`pluginSuggestionMarketplaces` is a Claude Code managed setting that names marketplaces, the catalogs Claude Code installs plugins from. Plugins in the named marketplaces may appear as install suggestions in the terminal. The built-in tips that Claude Code shows are unaffected by whatever this setting lists.